Someone who writes technical policy explainers keeps learning from the sales team that an old post is now wrong. Cyera's privacy and GRC (governance, risk and compliance) analyst had this problem, according to Joe Tustin, Principal Technologist for Applied AI. The analyst produces a lot of highly technical content, and a newly released policy could invalidate something he had posted earlier and would not think to update. Now he has a Claude agent. Whenever he posts something new, it scans everything that has ever been posted in that domain, calls out what is outdated, opens tickets, and assigns them to him to fix. Tustin said a task the analyst might have done once a month now runs automatically every week.